"This Week" is the calendar section of the Business Pulse report in the business-pulse output template, part of Anthropic's Small Business plugin. It lists meetings and deadlines as bullets, and the template's first bullet pairs the meeting or deadline with the external party and why it matters. The list is capped by the instruction "3–5 items max." The template also says to omit internal-only calendar noise. In the report's fixed order, it comes after Pipeline and before Watch List.